`--continue` and `--resume`, the Claude Code flags for returning to an earlier session, searched more widely as of version 2.1.118 (April 23, 2026). They began finding sessions that had added the current directory through the `/add-dir` command. The change applied to both flags.

```bash
claude --continue
claude --resume
```